**Where structured outputs is stable, by vendor**

Structured outputs, Claude's feature for responses that conform to a JSON schema, has stable status on each of these platforms:

| Vendor | Offerings |
|---|---|
| Anthropic | Claude API |
| AWS | Amazon Bedrock, Amazon Bedrock (bedrock-runtime), Claude Platform on AWS |
| Google Cloud | Claude Models on Google Cloud (Anthropic managed), Claude Models on Google Cloud (Google managed) |
| Microsoft | Microsoft Foundry |

None of the seven carries a beta label for this feature.